**Seeing both reasoning and progress from Claude Opus 5.6**

To view summaries of how Claude Opus 5.6 reasoned along with summaries of its progress updates (its longer text between tool calls), one setting is enough. The output interleaves both kinds rather than separating them. The setting is adaptive thinking with `display` equal to `"summarized"`, shown here in a Python SDK call to the Messages API:

```python
client.messages.create(
    model="claude-opus-5-6",
    max_tokens=16000,
    thinking={"type": "adaptive", "display": "summarized"},
    messages=[{"role": "user", "content": "..."}],
)
```